**Matching tasks to tools in the Privacy.com plugin for Claude**

The Privacy.com plugin for Claude, which works with virtual cards, provides ten tools. Its listing in the Claude marketplace gives the tools by name only, so the pairings below follow from the names and from the features that the listing describes.

*To make a new card.* The plugin can create new virtual cards of two types, Merchant-Locked and Single-Use. The tool whose name matches this task is `create_card`.

*To control how much a card can spend.* Spend limits are one of three features that the listing offers as examples of deeper control over payments. The matching name is `update_card_spend_limit`.

*To pause a card or undo a pause.* Card pausing is the second of those features, and two names relate to it: `pause_card` and `unpause_card`.

*To close a card.* Closing is the third feature, and the tool list includes `close_card`.

*To change a card's memo.* The list includes `update_card_memo`.

*To look things up.* The four remaining tools have names that begin with "get" or "list": `get_card`, `get_pan`, `list_cards` and `list_transactions`.

Work on many cards is also part of the plugin's stated scope. Card settings can be managed in bulk from Claude, and the listing presents the plugin as an AI-powered virtual card agent for making changes "programmatically and at scale."